**Why a teleported session is missing from the VS Code Cloud list**

A session that was just teleported stays out of the Cloud session list in VS Code while its local copy still exists, a behavior set by Claude Code 2.1.333. For sessions that do appear, opening became more informative in that release. A refusal comes with its reason, a failure offers a link to claude.ai, and Remote Control sessions carry a label. These improvements belong to the extension's Cloud tab.